# How to capture full API request bodies from Claude Code

Claude Code can log the parameters that it sends to the Messages API as the OpenTelemetry event `claude_code.api_request_body` (`event.name` is `"api_request_body"`). The event is logged for API request attempts only when the environment variable `OTEL_LOG_RAW_API_BODIES` is set. These steps use file mode, which keeps each body whole.

**1. Enable telemetry and a logs exporter, then choose a directory.** The value has the form `file:<dir>`.

```bash
export CLAUDE_CODE_ENABLE_TELEMETRY=1
export OTEL_LOGS_EXPORTER=otlp
export OTEL_EXPORTER_OTLP_PROTOCOL=grpc
export OTEL_EXPORTER_OTLP_ENDPOINT=http://localhost:4317
export OTEL_LOG_RAW_API_BODIES=file:/tmp/claude-bodies
claude
```

**2. Find the event in the backend.** Its `model` attribute is the model identifier from the request parameters, and `query_source` is the subsystem that issued the request, for example `"compact"`.

**3. Open the file.** File mode emits no inline `body` attribute. The event carries `body_ref`, an absolute path that follows the pattern `<dir>/<uuid>.request.json`, and that file holds the untruncated request body.

**4. Match the request to its response.** On Claude Code v2.1.274 or later, each attempt's body gets a UUID in `request_body_id`. The `api_response_body` event for the attempt that succeeds repeats that UUID. Searching for the value from a response leads to the exact request that produced it.

Setting the variable to `1` selects inline mode, which places the content in the event itself and truncates it at the content limit, 60 KB by default.